**Questions about surprising results with Claude Enterprise custom roles**

Custom roles are permission sets on the Claude Enterprise plan that apply to members whose role is "Custom." These answers cover outcomes administrators often don't expect.

*A member I set to "Custom" is back on another role. Why?*
With SCIM directory sync and group mappings both enabled, the sync owns every member's role. Someone set to "Custom" before group mappings were enabled reverts to their mapped role on the next full sync, unless they are in an identity provider (IdP) group mapped to "Custom."

*Why can't even an Owner change a certain feature?*
It may be under a platform-level override. As part of an organization's contract, Anthropic may force a feature on or off, and organization settings can't alter that. These overrides are the first level of the feature access chain.

*Can an organization-level toggle block an admin permission?*
No. The four-level precedence chain governs capabilities only. Neither an organization toggle nor a member's personal settings gates an admin permission, so a grant in the custom role means the member has the access.

*I turned off Share projects. Why are projects still shared?*
That capability controls the ability to share projects with other users, groups, or the organization, and switching it off leaves existing shares as they are. Separately, the new version of projects (beta) can't be shared at all.

*The role grants Claude Code remote control, so why doesn't it work?*
Controlling sessions on one's own computer from Claude Mobile or claude.ai/code also requires the Claude Code cloud sessions capability.